"Distributed State Rules" is a short list in the Zoom plugin's reference "Distributed Meeting Creation and Event Processing with Fallbacks", found in the anthropics/knowledge-work-plugins repository. Its first rule reads: "Meeting state is event-sourced or projection-based, not only request-response based." A projection here is the stored view of a meeting built from incoming events. In the reference topology, webhooks pass through a queue to projection workers, which feed the meeting state store.